A product manager wants numbers from his company's customer forum to bring to a roadmap review. He has heard that the forum, a Gainsight Customer Community, can be connected to Claude, and he asks which of the available tools are named for measurement and reporting.

The plugin in question is Gainsight (Customer Communities), the Gainsight Community MCP listed in the Claude marketplace. Six of its 13 tools begin with the `analytics_` prefix, which makes this its largest group:

- `analytics_audience`
- `analytics_community_health`
- `analytics_content_performance`
- `analytics_individual_user_profile`
- `analytics_product_ideas`
- `analytics_user_trends`

Given his job, `analytics_product_ideas` is the name he notices first. A seventh tool on the listing, `search_analytics`, also contains the word "analytics", but it starts with `search_` and belongs with the plugin's search tools.